# Decision guide: is re-ranking with Claude worth adding?

Re-ranking sends the merged results of a hybrid search (vector plus BM25) to an LLM such as Claude, which puts them in a better order before they are returned. Three trade-offs bear on the decision.

| Factor | Effect of re-ranking |
|---|---|
| Accuracy | Improves, because the LLM understands context and intent better than pure similarity scores do |
| Latency | Increases, because an additional LLM call has to complete |
| Cost | Increases, because each search requires an LLM API call |

**How much does the order of results matter?** The case for re-ranking is strongest when precise retrieval is critical to the use case. More broadly, many applications find that the accuracy improvement justifies the added waiting time and expense.

**What does the improvement look like?** The Claude Academy course on Claude with Google Cloud's Vertex AI tested the query "what did the eng team do with INC-2023-Q4-011?". With re-ranking in place, the Software Engineering section appeared first, ahead of the Cybersecurity section. Claude had recognized that the question concerned the engineering team's involvement with the incident.

**Can the delay be reduced?** The extra call remains, but it can be made much faster. Assign a unique ID to each text chunk in advance and ask Claude to reply with just those IDs in the preferred order. The design to avoid is one in which Claude returns each relevant document in full, since the application then sits idle while long passages are copied out.